A game studio moves its build-automation agent's commands onto its own servers. While writing the runbook, the lead engineer gets stuck on one question: does securing the setup now fall entirely on the studio, or does Anthropic still handle all of it?

Neither is right. Security for self-hosted sandbox environments in Claude Managed Agents, a beta feature, follows a shared responsibility model, so the studio and Anthropic each carry part of it.

The system itself is spread across both parties. Anthropic keeps running the agent and stores skills and memory stores. The studio runs the environment worker, the process that executes tool calls, and its sandbox holds a copy of the skills and memory stores for the session. Tool inputs and outputs travel to Anthropic's side so the model can act on results. The runbook should treat security as shared and follow the security model for self-hosted sandboxes.